# Questions and answers: labeling a conversation timeline with the TypeScript Agent SDK

**How do I tell a replayed user turn from an ordinary user message?**
Both have `type: "user"`, but only `SDKUserMessageReplay` has `isReplay: true`. Replays reach the stream when the `extraArgs` option is `{ "replay-user-messages": null }`.

**Which fields of a replay can my timeline rely on?**
`uuid` and `session_id` are mandatory on a replay, although they are optional on `SDKUserMessage`. `message` (a `MessageParam`) and `parent_tool_use_id` are always defined as well, and the latter may be `null`. Treat `origin`, `isSynthetic`, `client_composed` and `tool_use_result` as possibly missing.

**How can I mark a turn that picked up after a restart?**
Read `resume_reason` on the `SDKResultMessage`, the final result message. It is optional and gives the reason this turn continues one that a restart interrupted. Check it whether the `subtype` is `"success"` or an error subtype, because both arms of the type define it.

**The user typed `/reload-plugins`. Why does the result say `reload_plugins`?**
The `local_command` field, available on success results in Agent SDK v0.3.268 or later, names a command that completed the turn without entering the agent loop. Its value is folded to lowercase letters and underscores, so the slash is gone and the hyphen has become an underscore.

**Why do different commands show the same label?**
Two groups report a shared name:

| Command | `local_command` |
|---|---|
| Provided by an MCP server | `mcp` |
| Built-in `/mcp` | `mcp` |
| Defined by you | `custom` |

A timeline that needs the exact name of such a command can't recover it from this field.